"Engineers, agents, and Black Friday: what Shopify learned at peak," a webinar listed on claude.com for December 3, 2026, is introduced with two claims about the shopping weekend. The listing says that every Black Friday, millions of merchants run their biggest weekend on Shopify. It then adds a point about the year in question: "This year, AI agents shop alongside their customers," meaning the customers of those merchants.